**Keeping earlier thinking blocks valid in a long conversation**

An application that wants the thinking blocks in a Claude API conversation to stay valid should fix its advising setup at the start and leave it alone. Adjusting the `caching` option on turn ten would invalidate them. So would naming a different `model`, or withdrawing the tool entirely, since all three are edits to `tools`. A new configuration belongs in a new conversation, and `caching` is chosen a single time. The rule concerns the advisor tool, the beta feature (`advisor-tool-2026-03-01`) that lets one Claude model consult another.